**`notifications/events/heartbeat` (MCP Events extension)**

`notifications/events/heartbeat` is the keepalive message that a Model Context Protocol server MUST send periodically on an `events/stream` push stream under SEP-3415, the Events extension proposal created 2026-10-05. It lets the client distinguish "nothing to send" from a dead connection. It also serves the server: a write to a dead connection fails, which reveals a departed client, so the subscription and its upstream resources can be released.

```json
{"jsonrpc":"2.0","method":"notifications/events/heartbeat","params":{"cursor":"historyId_99850","_meta":{"io.modelcontextprotocol/subscriptionId":1}}}
```